**Two admins, two ways to connect Google to Claude Tag**

The office manager of a six-person architecture studio wants Claude answering questions from project folders by this afternoon. For her, Google sign-in (OAuth) is the fastest path in Claude Tag: she selects **Google Drive** in the **Add a connector** dialog and signs in with a Google account that has access to those folders. That account should be a dedicated one, because the connector is shared.

A platform engineer at a logistics firm has a different goal. He wants Claude to appear in Google as a machine identity instead of a login. He uses a GCP service-account key through the **Custom connector** entry. That route suits a dedicated non-human identity in Google with auditable access. It is also the one to pick when domain-wide delegation across a Google Workspace is needed.